Consultant Ingrid switches between two customers' Google Cloud projects every week. Today Claude Code reports `Google Cloud authentication failed`, and refreshing her credentials did not clear it. Both customers use Claude Models on Google Cloud (Anthropic managed), the Claude API that Anthropic runs through a Google Cloud project, so she may be aimed at the wrong customer's setup.

The `/status` command in Claude Code answers that. The `GCP project` line should name the project she intends to use, and the `Workspace ID` line should show her workspace ID, a value starting with `wrkspc_`.

Each mismatch has its own variable. When the project line names another project, or no such line exists, she sets `ANTHROPIC_GOOGLE_CLOUD_PROJECT` to the correct project ID. When the workspace line shows another ID, she sets `ANTHROPIC_GOOGLE_CLOUD_WORKSPACE_ID`. After either change she restarts Claude Code.